A person whose work is contributed to Anthropic keeps all right, title, and interest in it, except for a license. Two groups receive that license: Anthropic itself and those who receive software that Anthropic distributes. Everything outside the grant stays reserved to the Contributor under the Individual Contributor License Agreement, version 2.2, that Anthropic publishes for the Claude for Financial Advisors project.